**Q: I'm new to this, so apologies if it's obvious. When my coordinator in Claude Managed Agents "asks its advisor", do I need to write code that summarizes what has happened and passes the answer back?**

You don't. The advisor is a model named in the coordinator's `multiagent` roster with `{"type": "advisor", "model": ...}`, a feature of the Managed Agents beta. When the coordinator calls its advisor tool, the platform shows the advisor model the conversation so far, and the guidance comes back into the coordinator's current turn.

The Claude Cookbook's sales-proposal example, published May 3, 2026, uses this as a sanity check on the case-study picks and the pricing framing before the proposal gets written. Its coordinator's system prompt says: "Before writing, consult your advisor to check the case-study picks and the pricing framing against the prospect's priorities."